# Reading the cosign check for an MCP tunnel release, piece by piece

Cosign 3 or later is among the tools required to deploy the Claude Enterprise MCP tunnel stack on Kubernetes, along with `kubectl`, Helm 3.19 or later, and OpenSSL 3. (The cluster needs room for three pods that request 1 CPU and 1 GiB of memory each: two running, one added in a rollout.) Cosign verifies the release, and one artifact's check looks like this in bash or zsh:

```bash
set -- \
  --certificate-identity-regexp '^https://github\.com/anthropics/(mcp-gateway|tunnel)/\.github/workflows/publish\.yml@refs/heads/main$' \
  --certificate-oidc-issuer https://token.actions.githubusercontent.com
REF=us-docker.pkg.dev/anthropic-public-registry/images/tunnel-client@<client-digest>
cosign verify "$@" "$REF" > /dev/null &&
  cosign verify-attestation --type slsaprovenance1 "$@" "$REF" > /dev/null &&
  echo "Verified $REF"
```

The `set --` line stores two flags that both commands reuse as `"$@"`: the pattern for the expected signing identity and the OIDC issuer. `cosign verify` checks the signature, and `cosign verify-attestation --type slsaprovenance1` checks the provenance. The `Verified` line prints only after both succeed.

One artifact isn't enough. The same pair of commands runs against all three references:

- `us-docker.pkg.dev/anthropic-public-registry/charts/tunnel@<chart-digest>`
- `us-docker.pkg.dev/anthropic-public-registry/images/tunnel-gateway@<gateway-digest>`
- `us-docker.pkg.dev/anthropic-public-registry/images/tunnel-client@<client-digest>`

Each placeholder is replaced by a `sha256:` digest from the MCP tunnel releases page, not from the registry, because older signed releases would pass too.

The result has two outcomes. When the chart and both images pass, deploy by those digests, copying the release to a private registry if you want to use one. When only one or two pass, or none, the release must not be deployed.